**Limits on Adjudicate and Synthesize in the fraud-detection skill**

Adjudicate and Synthesize are the two model-driven stages that follow Detect in the fraud-detection skill of Anthropic's anthropics/healthcare repository. Adjudicate may dismiss a finding or downgrade it, giving an auditable reason, but it never adds a finding and never changes a finding's dollars. Synthesize writes narratives that are kept separate and clearly marked as model output. Those narratives never introduce a number that the deterministic floor, the code-based detection layer, did not compute.